**`"drop_block"`: three sound roles and one misuse**

`"drop_block"`, a value of the Claude API beta setting `thinking.block_binding.prefix_mismatch_behavior`, drops `thinking` blocks whose earlier conversation was altered. It serves as a measurement tool, as a recorded stopgap while a history change is being fixed, and as a planned drop, for example after a summary written by your own code. The misuse is leaving it on to hide a change the code keeps making: requests succeed, but the edit remains unfixed.